A stationery shop sells custom invitations, and its agent on Claude Fable 5 spends an hour in the background preparing wording, seating cards and a print order. Customers want the invitation text early. The developer's workaround makes the agent end its turn to hand over the draft, then restarts it for the remaining work.

A client-side tool called `send_to_user` removes that stop and restart. The tool's input is the message to display. When Claude Fable 5 calls it, the shop's application renders the input directly in its UI and returns a simple acknowledgement as the tool result, and the turn carries on. Tool inputs are never summarized, so the invitation wording reaches the customer intact.

The system prompt must also tell the model to use the tool for content the user has to read verbatim. Without that instruction, Claude Fable 5 rarely calls it.